NYDFS (the New York Department of Financial Services), the Virginia Attorney General and the Colorado Attorney General each have an entry in the Regulatory Source Catalog for reg-feed-watcher, a skill in Anthropic's claude-for-legal regulatory-legal plugin. The NYDFS press release page covers enforcement, regulations and cybersecurity (Part 500). Virginia's page carries press releases and oversight of the VCDPA, the Virginia Consumer Data Protection Act. Colorado's page carries press releases and Colorado Privacy Act rulemaking, which the catalog notes is also published via the SOS.